A teaching assistant for a programming course is building an extension for Claude Code that shows students how their session is set up: what Claude is allowed to do, which external tool servers are there, and which plugins have loaded. She needs to look at these things without changing them.

Extensions of this kind are called mods, and Claude Code 2.1.333 gave them read-only `$.state` values under `plugin: "engine"`. Those values cover the permission mode and rules, the MCP servers, terminal focus and the loaded plugins. Her mod reads each one from `$.state` under `plugin: "engine"` and displays it. Since the values are read-only, the mod can report the permission mode or the plugin list this way but cannot set either one through them.